`organization_id` in the Anthropic Terraform provider is the UUID of the organization to manage. You can find it in the Claude Console settings or by running `ant auth status`. It is required when `platform` is `anthropic` and not allowed otherwise. The provider stops if the credentials belong to another organization, and the value `unchecked` skips that check.

```terraform
provider "anthropic" {
  organization_id = "00000000-0000-0000-0000-000000000000"
}
```